Clarifying Questions is Phase 3 of the `/feature-dev` workflow in Anthropic's Feature Development Plugin, with the goal of filling in gaps and resolving all ambiguities. The phase reviews the codebase findings alongside the feature request and identifies aspects that are underspecified. Five kinds are listed in the plugin's README: edge cases, error handling, integration points, backward compatibility and performance needs.